# Timeline: five sessions on their way into a dream

The "Agents that remember" workshop (Code with Claude 2026, Workshop W3) builds up a set of Claude Managed Agents sessions and then hands five of them to Dreaming, a batch job that distills a memory store and past transcripts into a new store.

**Setup.** A bootstrap script, which requires the research preview, creates or reuses an agent (`$AGENT`) and an environment (`$ENV`) and seeds three historical sessions, `$HIST1`, `$HIST2` and `$HIST3`.

**Baseline.** A write test and a recall test run without memory, and the second session does not know what the first was told.

**Step 2b.** Both tests are repeated with the same memory store attached to each session. Agent and environment stay as they were, and only the sessions are new. The write session is created like this, where `$MEM_RESOURCE` holds the JSON that describes the store:

```bash
SES_C=$(ant beta:sessions create --agent "$AGENT" --environment-id "$ENV" \
  --title "Attended — CMA talk (with memory)" \
  --resource "$MEM_RESOURCE" --format json | jq -r .id)
```

A message reaches it through `ant beta:sessions:events send --session-id "$SES_C" --event '{"type":"user.message",...}'`. After waiting for the reply, the user creates the recall session, `$SES_D`, in the same way and sends the question.

**Step 3a.** The command `ant beta:dreams create --model claude-opus-4-7` starts the dream. One `--input` flag carries `{"type":"memory_store","memory_store_id":...}`, and a second carries `{"type":"sessions","session_ids":[...]}` listing the three seeded sessions plus `$SES_C` and `$SES_D`. The `--instructions` flag adds the text "I am attending CwC, and I want to remember what I've learned." As with the sessions, `--format json | jq -r .id` captures the ID, this time into `$DREAM`.